**Finding the organization and agent behind a Claude Tag request**

A verifier that needs to know which organization and which agent sent a Claude Tag request through Federated agent access finds both IDs in the identity token. In a token with made-up IDs, `tenant` is `org_01Hx7rQkPzT9sN3mVbJw2eYd` (the Claude organization ID) and `agent_id` is `cagt_01Mz4kVnXr8TqWb2pLsJ7hYe`. Those same values appear together in one string, after `org/` and `agent/`:

```
wimse://identity.anthropic.com/org/org_01Hx7rQkPzT9sN3mVbJw2eYd/agent/cagt_01Mz4kVnXr8TqWb2pLsJ7hYe
```

That string is the subject, carried in the `sub` claim, and its pattern is `wimse://identity.anthropic.com/org/<organization ID>/agent/<agent ID>`.